The ZDR feature-lockdown statement, where ZDR means Zero Data Retention, is scoped to a single Claude Platform on AWS workspace. Its `Resource` element holds that workspace's ARN, not `*`. The statement blocks the creation of batches and files and nothing further. It has to be attached next to an Allow policy, because a Deny alone grants no permissions.

```json
{
  "Effect": "Deny",
  "Action": [
    "aws-external-anthropic:CreateBatchInference",
    "aws-external-anthropic:CreateFile"
  ],
  "Resource": "arn:aws:aws-external-anthropic:us-west-2:123456789012:workspace/wrkspc_01AbCdEf23GhIj"
}
```